Which columns does a log table need? Adaeze, a database administrator, is designing one for Claude API notifications and has drafted columns for agent name and environment settings, assuming each message describes the resource in full.

The Claude API's beta webhooks list a much smaller shape. The `data` object for agent, deployment, deployment run, environment and session events carries `type`, the ID of the triggering resource (`agent_id`, `deployment_id`, `deployment_run_id`, `environment_id` or `session_id`), `organization_id`, `workspace_id` and the deprecated `id`. Session thread events add `session_thread_id`. All the IDs are strings, and no other resource fields, such as names or settings, are listed for these objects. Adaeze drops her extra columns and keeps text columns for the event type, the resource ID, the organization and the workspace. She fills the resource column from the named field, since `id` inside `data` is deprecated.